A small agency is setting up Claude for two jobs: crunching client spreadsheets and drafting commit messages for its web developers. The lead wants proven wording to imitate so that each set of instructions gets picked at the right time.

Each job becomes an Agent Skill whose `description` field Claude uses for selection. Anthropic offers an effective example for both. The Excel analysis one names file types and data shapes as triggers:

```yaml
description: Analyze Excel spreadsheets, create pivot tables, generate charts. Use when analyzing Excel files, spreadsheets, tabular data, or .xlsx files.
```

The Git commit helper one names what the user asks for:

```yaml
description: Generate descriptive commit messages by analyzing git diffs. Use when the user asks for help writing commit messages or reviewing staged changes.
```

Each line belongs in the frontmatter of its own `SKILL.md`.